**Study aid: sorting file check coverage by who moved the content**

File checks (Inference hooks, beta for Claude Enterprise organizations) send details of some claude.ai uploads to an organization's AI security server for an allow or deny verdict. Asking who put the content there makes the coverage easier to remember.

**The member.** Files attached in a chat or project are covered, in the unified Claude experience, Claude Desktop and the mobile apps too. Project documents that the member saves are covered. A connector attachment counts when it is stored as a file, as an image is. A plain text or code file that the app reads itself is an exception.

**A tool signed in as the member.** When Claude Code or Cowork on the member's computer writes a project document while signed in with the member's account, that document is covered. As products, though, Claude Code and Cowork aren't checked, or aren't always checked.

**Claude.** A file such as a spreadsheet that Claude saves to a project from the environment where it runs code is covered; project documents that Claude writes there are not included. Files that Claude fetches or sends through a connector, or moves from a linked computer, aren't checked, or aren't always checked.

**Another system.** Text synced from Google Drive or another connected source, files from Slack, Microsoft Teams, Discord or email, and meeting content carry that same caveat.

Location matters as well. Cloud sessions (including a chat that continues as one), the new version of projects, the Files API, Claude Tag and Claude in Chrome aren't checked, or aren't always checked. Any upload not named as covered might not be checked.